A finance controller at a software company is asked to approve engineering time for reusing repeated AI context instead of paying to process it fresh. She wants evidence that such work shows up on an invoice.

Dust's numbers, from Anthropic's customer case study, show what one company achieved. After optimizing prompt caching with Claude, the AI agent platform raised cache reads, the input served from cache, from about 30% to 65% of input tokens. Input spend fell 22%, and overall model spend fell 18–19%, roughly $10K saved per day. The case study says the efficiency gives Dust more capacity to run agents deeper and longer rather than spending it on repeated context. These figures describe Dust's own workload.